**Harmless calls are suddenly blocked**

Late in the month, Omar's reporting agent starts getting errors on routine tool calls. He assumes the server now considers them dangerous and begins rewriting his prompts.

He should read the reason first. Under the `auto` permission policy in Claude Managed Agents (beta), where the server judges each invocation, a `deny` judgement has two current grounds, given in `reason_code` inside the event's `evaluation.evaluated_permission`:

- "high_risk": the server judged the invocation high-risk.
- "indeterminate": the server reached no judgement and did not hold the call for client approval, for example because the organization is out of credits or has reached a spend limit.

Either way the call is not executed, and an error tool result is appended in its place. If Omar sees "indeterminate", his organization's credits and spend limit are worth checking. His code must also accept reason values beyond these two.